**Q: Our CI still runs an older Python next to 3.10 and up. Can I just bump `anthropic` to 1.x in the requirements and leave everything else alone?**

Not if any supported interpreter is below 3.10. The `anthropic` Python SDK 1.x requires Python 3.10 or newer, so the project's Python floor (the lowest version it declares support for) may have to rise, and CI matrix entries below 3.10 have to go.

Treat the move from 0.x as three related edits: change the `anthropic` requirement to 1.x in whatever pin style the project already uses, regenerate the lockfile, and raise the floor and CI matrix where needed. Propose the floor and matrix change as its own hunk, because dropping Python versions is a decision for the project's owners.